Before a committee meeting, a doctoral candidate wants to know whether one setback could sink her whole project. Phase 6 of the Parameter Fixation Strategy reference in Anthropic's bio-research plugin provides a Parameter Flexibility Matrix for this check. It has six rows: system, question, tool, application, timeline and resources. For each she records whether it is currently fixed (F, must stay) or floating (FL, could change), which it should be, and whether it could float if a problem arises: Yes, No or Maybe.

Her flexibility score is the count of Yes and Maybe answers. The reference's risk rule is: "If <3 can float, you're brittle". Suppose she marks tool as Yes, timeline as Maybe and the other four as No. Her score is 2, so the project counts as brittle. She then notes pivot potential, the parameters that provide escape routes.